**Q: I've burned through almost my whole week of Claude usage and it's only midweek. My account shows a "weekly reset" offer. If I use it, do I get a small top-up or the whole thing back? And do I have to wait for it to kick in?**

You get the whole thing back, with no wait. A weekly reset puts your Claude weekly usage limit back to full as soon as you use it. It's one type of limit reset, an offer given occasionally to eligible plans. Your weekly limits will still reset on their usual day and time afterward. One exception applies to some Team plans: if your team has shared daily and weekly limits on its total usage, the reset leaves those in place.